# Choosing how Claude Code authenticates to Amazon Bedrock

When Claude Code (the CLI and IDE extensions) runs on Amazon Bedrock, it reads the default AWS SDK credential chain. A machine that already supplies credentials to that chain, such as an EC2 instance profile, needs no credential setup. Otherwise, the right method depends on how you access your AWS account.

**You sign in through IAM Identity Center.** Use an SSO profile. If none exists yet, `aws configure sso` creates one after asking for an SSO start URL and an SSO region. Your AWS administrator can supply both values, or you can find them under **Access keys** in the AWS access portal.

**You sign in as the root user, as an IAM user, or through federation with IAM.** AWS recommends `aws login`, which signs you in through the browser with your AWS Management Console credentials. It needs AWS CLI 2.32.0 or later. A session lasts up to 12 hours, and then you run the command again.

**You hold an IAM user's access key.** `aws configure` prompts for the access key ID, the secret access key and a default region, then stores the key in the `default` profile of `~/.aws/credentials` for the chain to read. AWS warns against IAM user access keys when you develop purpose-built software or work with real data.

**You want a credential that works only for Bedrock.** An Amazon Bedrock API key is a bearer token that replaces AWS credentials. Claude Code authenticates with it when `AWS_BEARER_TOKEN_BEDROCK` is set. There are two types:

| Key type | Lifetime | AWS guidance |
|---|---|---|
| Short-term | Up to 12 hours | Preferred over long-term keys for production |
| Long-term | Until an expiration date you set | Recommended only for exploration |